**Which identifier goes after the colon**

Holding a list of email addresses, project names and group UUIDs, a systems administrator at an architecture firm wants Claude chat project activity for just those items and is unsure which values will work.

On the Claude API's Get Chat Project Usage endpoint (`GET /v1/organizations/analytics/apps/chat/projects`, Claude Enterprise plan, `read:analytics` key), `filter[]` entries are written `dimension:value` and take tagged ids, meaning identifiers with a type prefix. `project_id` takes `claude_proj_...`, and `user_id` takes `user_...` as emitted in responses. `rbac_group_id`, which names an RBAC (role-based access control) group, takes either `rbac_group_...`, as emitted in responses and by the spend-limits API, or a bare group UUID. His UUIDs are therefore usable as they are.

A group filter uses time-of-usage attribution: it matches users who held the group at any point during each covered UTC day. Someone who left the group at noon still matches for that day.